**What to do with old action instances**

During conversations in the Claude Agent SDK's email-agent demo (anthropics/claude-agent-sdk-demos), the chat agent creates action instances: clickable operations made from a template plus concrete parameters, each stamped with a `createdAt` time and tied to a `sessionId`. Old ones aren't meant to be kept indefinitely. The demo's Actions Specification (v2) recommends removing them on a periodic basis, and lists this pruning among its best practices under the name resource cleanup.